**Q: Our developers sign in to the Enterprise Admin Console from Claude Code. I'm about to roll out a new `managed-settings.json` for our Claude Desktop on third-party setup. Will the console settings keep working for them?**

Not unless you also name your organization in the new settings. When developers sign in to the Enterprise Admin Console from Claude Code, newly deployed Claude Code managed settings (the administrator policy for Claude Code) must include your organization's name as well as the key you are adding. If you skip that, Claude Code in the terminal and in VS Code ignores your console settings. Check for this case before you deploy the new managed settings.